Ashby's Claude plugin includes seven retrieval tools that cover candidates, interviews and pipelines. In the order that the Claude marketplace listing gives them, they are `get_candidate`, `get_interview_plan`, `get_interview_details`, `get_job_pipeline`, `get_pending_tasks`, `get_submitted_feedback` and `get_upcoming_interviews`. Each of the seven names begins with the `get_` prefix.